Priya runs a two-person company that makes scheduling software for veterinary clinics. Her MCP server is finished, three pilot clinics want it in Claude this week, and she also wants strangers to come across it eventually.

Claude offers two routes for an MCP server. A directory connector is a server listed in Anthropic's directory after Anthropic has reviewed it. A custom connector is a server that a user or an organization Owner adds to Claude by entering its URL, and Anthropic does not review it.

Priya doesn't have to pick one, because a developer can list a server, distribute it as a custom connector, or do both. She gives the pilot clinics her server URL so that a user or an Owner there can add it as a custom connector. Separately, she fills in the directory submission form to put the server through review for a listing.